Gaps & Unknowns and Recommended Next Steps are the final two parts of the research brief template in the customer-research skill, from Anthropic's customer-support plugin. The first records what remains unverified, and the second sets out actions and contacts:

```
### Gaps & Unknowns
- [What couldn't be confirmed]
- [What might need verification from a subject matter expert]

### Recommended Next Steps
- [Action if the answer needs to go to a customer]
- [Action if further research is needed]
- [Who to consult for verification if needed]
```